A news-digest service pauses any publisher that exhausts its monthly allowance and resumes at midnight in the publisher's local time zone. For a publisher in Tokyo, the first requests of the new month still fail.

The reset follows UTC. Under Linked billing, a beta feature of Claude Platform that bills an app's Claude requests to the customer's organization, the customer can set a monthly spend cap for the app. Once that cap is reached, refusals with `linked_organization_spend_limit_reached` last until 00:00 UTC on the first day of the next month, so the scheduler should use that moment.

A publisher that can't wait can raise or remove the cap on its Linked platforms page, using a member with the Admin or Billing role. The change takes about a minute to apply, so a retry sent a few seconds after saving can still be refused.